**What replacing a type-keyed table with a `switch` cost**

One subclass deleted and another loosened was the price when the scratch TypeScript port of toml 0.10.2 (Translation B) turned a dispatch table into a `switch` in `dumpValue`. `TomlNumpyEncoder` vanished, and `TomlPreserveCommentEncoder` came to rely on a duck-typed `isCommentValue`, which takes any leaf object having a `dump` function for a comment. The rulebook port (Translation A) invented a `Map<string|Function, DumpFunc>` keyed by `_py_type` tags and constructors, which subclasses mutate, because no rule covered type-keyed dicts. The run1-toml difference report in Anthropic's `code-migration-kit-with-claude-code` repository called `dump_funcs` load-bearing, ruled "rulebook right" and asked for A's mapping to be canonized as Amendment 5.